**Order of work when a thinking app adopts a newer model**

Changing only the model name is enough to break a Claude API request that carries this Python argument:

```python
thinking={"type": "enabled", "budget_tokens": 10000}
```

Claude Sonnet 4.6 still answers such a request, although the setting is deprecated on it. From Claude 4.7 onward, with Claude Opus 5.6 as one example, the reply is a 400 error. The rejected piece is the `"enabled"` type, which selects extended thinking. A team planning the upgrade therefore converts its requests to adaptive thinking first, so that nothing sent to the newer model uses `"enabled"`.